A support lead at a small software firm is drafting an on-call guide and wants every kind of failed-run error that a paused Claude Managed Agents deployment can report.

The Anthropic Terraform provider's `anthropic_beta_deployments` data source lists them under `items.paused_reason.error.error`, the block that holds the failed run's error. There are 14 read-only attributes:

```
agent_archived_error
environment_archived_error
environment_not_found_error
file_not_found_error
mcp_egress_blocked_error
memory_store_archived_error
organization_disabled_error
self_hosted_resources_unsupported_error
session_resource_not_found_error
skill_not_found_error
unknown_error
vault_archived_error
vault_not_found_error
workspace_archived_error
```

He gives the guide one entry for each of the 14 names. He also adds a note that the provider is beta pre-release software, so breaking changes may arrive as development continues.